The breakdown-diagnosis skill of the Claude for Manufacturing plugin has a fixed response to a request to close out or update a maintenance ticket. Claude is told to say that it never writes to a system of record and, where no connector to the CMMS (the maintenance system) is live, to say that as well. It then produces the close-out note itself as a labelled draft: what was found, what was done and what to watch, worded as a technician would fill the close-out field. Offering to close the ticket later is never allowed.